**Q: My token backend for the Zoom Video SDK is up. What quick end-to-end check should each client run before I call it working?**

The Video SDK Token Contract Test Spec, a reference file of the partner-built Zoom plugin in Anthropic's knowledge-work-plugins repository, defines a client-side smoke test for all platforms it covers: Android, iOS, macOS and Unity. It has five steps, in this order:

1. Request a token with the same `sessionName` pattern and a unique `userName`.
2. Join the session using the returned token.
3. Confirm the join success callback or event.
4. Start local media and verify the participant state event.
5. Leave the session and verify the cleanup callback or event.

Here `sessionName` is the session or topic identifier used to join, and `userName` is the display name in the session.